A commercial lawyer is marking up a software vendor's liability clause, and so many words are struck and inserted that the result is nearly unreadable. He asks whether he may simply write a new clause.

The vendor-agreement-review skill in Anthropic's claude-for-legal repository normally steers Claude toward small, targeted edits, but it allows one exception that fits this case. A whole clause may be replaced only when the counterparty's version is so far from the team's position that surgical edits would be harder to read than a fresh draft.

The exception comes with a condition: the transmittal, the note that accompanies the redlines, should state what was done. The skill's sample wording is: "We've replaced §8.2 rather than marking it up because the changes were extensive. Happy to walk you through the delta." That note explains the replacement and offers to go through the differences.